Two alert receivers at an auction-house cataloguing service both predate the company's encryption key. One had its secret renewed last month, and the other was never touched. When the key became unusable, the first went quiet and fetching it returned `500`, while fetching the second worked.

Both are organization webhook endpoints (beta on the Claude API), stored in a default workspace that uses a customer-managed encryption key. An endpoint depends on that key as soon as the key encrypts any one of its values, and replacing the signing secret did that for the first.

While Anthropic can't use the key, a dependent endpoint loses deliveries of every event type. Get and delete requests for it fail as well, usually with a `500`, so removing it mid-incident isn't an option. It stays enabled, and deliveries resume once the key is usable. Events dropped in between aren't resent.